Installing a connector extension from a local file stopped being supported on third-party (3P) deployments of Claude Desktop on 2026-06-23, when version v1.15200.0 dropped that route for `.mcpb` and `.dxt` files. Administrators who wanted a nested format for the bootstrap response got one in the same version: the v2 bootstrap-response JSON schema. Deployments built on the flat format kept their support, because the v1 flat schema stayed supported alongside v2.